Only one catch-all rule may exist per integration in a Tres Finance ERP rule set, and it serves as the fallback for every account field. When approved rules are written to `rules.json`, the entry for it carries `"is_default": true`; when it is sent through the `upsertRule` mutation, it carries `type: "DEFAULT"`. This rule is called the default rule, and both markers are specified in `tres-erp-rule-suggestions`, a skill in the TRES Finance plugin for Claude Code.